**The branch was deleted last week**

Fatima, a release engineer, has a weekly job that points an agent on Claude Managed Agents (beta, Claude API) at a release branch. This week the session reported a repository problem, and her script printed only "clone failed," its catch-all text for anything involving a repository.

The event list from `GET /v1/sessions/{session_id}/events` is more precise. The `session.error` event, which reports problems during session execution, has `error.type` equal to `repository_checkout_error`. That type means the requested branch or commit does not exist in the repository, and a teammate had indeed removed the branch.

A separate type, `repository_clone_error`, means the repository could not be cloned. Fatima updates her script to print a different notice for each: check the branch or commit for `repository_checkout_error`, and read the error's `message` for `repository_clone_error`.